# Code review: a shell helper for the Get User endpoint

A teammate submitted a short shell snippet that calls the Claude API to fetch one organization member by user ID:

```bash
USER_ID="user_01WxYzAbCdEfGhJkMnPqRsTu"

curl https://api.anthropic.com/v1/organizations/users/$USER_ID \
    -H 'anthropic-version: 2026-10-21' \
    -H "Authorization: Bearer $ANTHROPIC_API_KEY"
```

**URL.** Approved. The snippet targets Get User, `GET /v1/organizations/users/{user_id}`, which is the endpoint for retrieving one member when the ID is known. The value assigned to `USER_ID` matches the `id` in Anthropic's example response for this endpoint, which starts with `user_`.

**Authentication.** Approved. The API key travels as a Bearer token in the `Authorization` header, taken from the `ANTHROPIC_API_KEY` environment variable, the same arrangement as Anthropic's curl example.

**Version header.** One reviewer asked whether `anthropic-version` could be dropped. For Get User the header is an optional string, so it is not a required part of the request. Keeping it with the value `2026-10-21` matches Anthropic's example, and the team chose to leave it in.

**Handling the output.** The author plans to parse the JSON next. The example 200 response carries `id`, `added_at`, `email`, `name`, `role` and `type`, so those are the names to code against. In that example `type` is `"user"`, `role` is `"admin"`, and `added_at` is the timestamp string `"2024-10-30T23:58:27.427722Z"`. The reviewer suggested using those values as the fixture for the parser's first test.